Twelve of twelve scenarios came out byte-identical, once JSON was normalized, when a parity referee ran a TypeScript port against the live Python library it replaced. Even error messages agreed down to line and column, and one scenario confirmed that the port reproduces the original's defective output for embedded control characters, following the BUG(port) rule. Smoke and round-trip tests passed too, and strict tsc reported the port clean. These results belong to the toml 0.10.2 port in Run 1 of the Claude Code Migration Kit.